Claude in Chrome presents its work on sales call logging in two stages. First it lists the external meetings found on Google Calendar, each with its Salesforce match and a status such as "Ready to log" or "Needs input". Then it takes the user's quick summary of a call and drafts an activity log with Subject, Type, Related To and a Description that holds discussion points and next steps. An example draft has the subject "Discovery Call - Acme Corp" and the type "Call". All paid plan users can install the extension.